Before writing a retry feature for a fishing-charter booking assistant, a Go developer has to decide how a Claude API request saved as raw JSON gets turned back into something sendable. Their first draft uses the SDK's general helper for swapping a struct with any custom value.

That helper is `param.Override[T](any)`, but the Anthropic Go SDK prefers `param.SetJSON` for rebuilding parameters from raw JSON. It needs no spelled-out type parameter, and it makes the round-trip intent explicit. `param.SetJSON` has been available since v1.20.0 and lives in the `param` package:

```go
import "github.com/anthropics/anthropic-sdk-go/v2/packages/param"

var params anthropic.MessageNewParams
if err := params.UnmarshalJSON(b); err != nil {
	panic(err)
}
param.SetJSON(b, &params)
```

Here `b` holds the saved JSON. A value that is itself a union, such as one `ToolUnionParam`, skips the `UnmarshalJSON` call.